**Mid-conversation system messages as an orchestration-mode toggle**

A mid-conversation system message is a `{"role": "system", "content": ...}` entry in the Claude API `messages` array, available on the models and platforms that support the feature. The orchestration-mode example (Anthropic Python SDK, `claude-opus-5-6`) uses such messages to switch multiagent fan-out on and off. On each turn the user's message is appended first, followed by any system messages that are due. That order leaves every cached byte ahead of the notice untouched and obeys the rule that a system message follows a user turn.

```python
self.messages.append({"role": "user", "content": user_input})
self.messages.extend(self._due_system_messages())
```